Pitch, the presentation plugin in the Claude marketplace, has five tools that deal with share links and engagement tracking:

- `create-presentation-link`
- `list-presentation-links`
- `get-presentation-link-analytics`
- `get-presentation-link-visit`
- `list-presentation-link-visits`

These correspond to two abilities that Pitch's listing names: setting up share links for presentations and tracking engagement with them. Every one of the five tool names contains `presentation-link`.